**Sealed Safety Data storage** and **Safety Case and Transcript storage** are the two settings to inspect when an Enterprise Frontier Safeguards (beta) workspace save errors with Anthropic unable to check your Amazon S3 bucket's setup, or says only that workspace settings failed to update. Check that your bucket is still selected under both, then save again. If the error comes back, contact your Anthropic account team.